**Q: My importer crashed on a Compliance API record where the federated actor's provider was `oidc` and `issuer` was null. I assumed an OIDC provider always has an issuer URL. Is the record broken?**

The record is valid, and the null carries meaning. In activity records from `GET /v1/compliance/activities`, a `federated_actor` whose `provider` has type `oidc` is an external identity asserted by a customer-registered OIDC federation issuer. The provider's `issuer` field normally holds that issuer's URL, but it is null when the presented credential failed verification:

```json
{ "type": "oidc", "issuer": null }
```

The field is defined as an optional string or null, so the importer needs to accept a URL, a null value and a missing field.